The Image Enhancer plugin in the Claude marketplace, which sharpens and restores photos from a user's MegaScenes library, is made of two components. The first is a connector called Megascenes Image Enhancer, and the site that it connects to is megascenes.com. The second is a skill named image-enhancer. Both appear under the heading "What's included" on the plugin's listing.